A greenhouse operator's developer is rewriting the tool settings for a climate-control agent and has two per-tool entries in doubt. One is for the vent tool and would be sent without any approval setting. The other keeps the heater tool switched off, and she is considering not sending it at all.

Claude Managed Agents on Amazon Bedrock (beta) handles these cases differently when a toolset is sent. A `configs` entry with no policy is saved with the toolset's policy from that request. If the request sets the toolset to `{"type": "always_ask"}`, the vent entry is stored with `always_ask`.

An entry that is left out is dropped. Its tool then follows the toolset's settings, including whether it's enabled, so the heater tool could become available. To keep it off, she includes the heater entry in the request.